Commercial contracting involves several recurring jobs: checking an NDA, vendor agreement or SaaS subscription against the positions in a sales-side or purchasing-side playbook, catching renewal and cancel-by dates in time, getting an escalation to the correct approver, and explaining a review to business colleagues in readable form. In Claude Cowork, a single plugin covers all four. Among the twelve practice-area plugins offered to legal teams, the one for this work is Commercial Legal.